**Q: Which tools ship with D&B Digital Audiences for Claude? Exact names, please.**

The Claude marketplace listing for Dun & Bradstreet's D&B Digital Audiences plugin shows five tools:

- `atportal_taxonomy_search_request`
- `atportal_taxonomy_search_status`
- `atportal_taxonomy_search_download`
- `atportal_taxonomy_search_download_status`
- `atportal_user_profile`

All five names begin with `atportal_`. Four of them share the longer prefix `atportal_taxonomy_search_` and end in `request`, `status`, `download` or `download_status`. The fifth, `atportal_user_profile`, is the only one outside that group. Note that two of the names end in `status`, so `atportal_taxonomy_search_status` and `atportal_taxonomy_search_download_status` are separate tools. The plugin itself is aimed at marketers and media teams who want to discover and explore audience segments within Claude.